**Do we need to get the DPA added to our terms?**

*I'm doing the paperwork for our Claude Enterprise deployment. My checklist says to ask each vendor to attach their data processing addendum to the contract. Do I need to chase Anthropic for that?*

You don't need to ask for it to be attached. Anthropic's Data Processing Addendum (DPA) is automatically incorporated into the Commercial Terms of Service, so it's already part of those terms. Anthropic makes the DPA available to view, so you can read it for your review. Don't mix it up with the Business Associate Agreement (BAA), which works differently: a BAA is something you request and execute with Anthropic, whereas the DPA is incorporated automatically.